# How to call the Usage and Cost Analytics API over plain HTTP

Without the SDK or the `ant` CLI, your client takes over several jobs that those tools normally handle. The steps below cover them for the Usage and Cost Analytics API, which is in beta.

**1. Pick the path.** Token counts and request counts come from `GET /v1/organizations/analytics/usage`. Spend in USD comes from `GET /v1/organizations/analytics/cost`. Neither path changes between Claude Console and Claude Enterprise organizations, and the parameters and response fields are shared too.

**2. Attach the two required headers.** Every request needs the beta header and an `anthropic-version` header. The SDK and the CLI add both automatically, but a hand-written client has to send them each time.

**3. Authenticate.** A key goes in `x-api-key`. An access token goes in an `authorization: Bearer` header, which replaces `x-api-key`.

**4. Identify your integration.** Set a User-Agent that names your app, which helps Anthropic understand usage patterns.

With a token, a request has this shape (angle brackets mark your own values):

```text
GET /v1/organizations/analytics/cost
anthropic-beta: analytics-usage-cost-2026-08-24
anthropic-version: <API version>
authorization: Bearer <access token>
User-Agent: YourApp/1.0.0 (https://yourapp.com)
```

**5. Read the envelope.** The rows are in `data`. Beside them sit `has_more`, `next_page` and `data_refreshed_at`. One response is one page, so check `has_more` before treating the rows as the whole result. The SDK and the CLI fetch remaining pages for you while you read, which is why `limit` there controls only how big each page is.

If you later move to the SDK or the CLI with a token, export it as `ANTHROPIC_AUTH_TOKEN` and remove `ANTHROPIC_API_KEY`, since the key wins when both are set.